**I keep re-attaching the same style guide every time I start a new conversation with Claude. Surely there's a better way?**

Put the style guide in a project's Files section. Claude gives you two places to upload a file: an individual chat, or the Files section of a project. A file added to a project's Files section serves as persistent reference across conversations, so you don't need to attach it again each time. Uploading to a single chat suits a document you only need for that one exchange. Check the size before you move it, because project files are capped at 30MB each, while chat uploads allow 500MB per file.